**Claude Code does not send plugin usage to authors**

Claude Code records a plugin's usage on the machine of each person who installed it and does not report that usage back to the author. What an author can learn depends on their relationship to those people. Administering Claude Code for the users' organization is one route, and asking them as teammates is another. With neither, the author has no usage signal from Claude Code for that plugin. For a plugin listed in Anthropic's directory, claude.com has a page called Track published plugin usage.